Claude Code remote control is a capability that custom roles can grant or restrict on Claude Enterprise plans. With it, members can control Claude Code sessions that are running on their own computer from claude.ai/code or from Claude Mobile. It requires the Claude Code cloud sessions capability, so granting remote control has no effect while cloud sessions are off for the member.